After prototyping an add-on inventory tool in Python, a developer at a rail operator has to port it to the Java service that the team runs, and a colleague wants the same data from a shell. The tool calls the Plugins API of a Claude Enterprise organization, and the Python SDK prototype looks like this:

```python
client = anthropic.Anthropic()

plugins = client.organization.plugins.list(owner_type="organization", limit=20)
```

The entry point is `client.organization`, spelled to suit each language. Java and Rust use `client.organization()`, C# and Go use `client.Organization`, and PHP uses `$client->organization`. The colleague can use the `ant` CLI, where these endpoints live under `ant organization`.

Neither the port nor the shell version has to set `anthropic-version`, because the SDKs and the CLI send that header automatically. An Enterprise Admin API key is still required; the example reads it from `ANTHROPIC_API_KEY`.